**Loading test-data skills and tools into Claude Code**

Getting both the TestDino skills and TestDino's remote MCP server into Claude Code is done through a plugin install. The tools do not appear until the user has opened a new chat and completed the sign-in prompt. Before that, the marketplace `testdino-hq/TestDino-Plugins` is added and the plugin is installed from it:

```text
/plugin marketplace add testdino-hq/TestDino-Plugins
/plugin install testdino@testdino-plugins
```

The installed package, `testdino@testdino-plugins`, is the TestDino plugin for Claude Code.